Ingrid runs the open source program at a mid-sized software firm. Two of her colleagues want to contribute to the Model Context Protocol (MCP): one has a code fix and a correction to the specification text, and the other has an improved paragraph for a guide. Ingrid's approval form asks under which terms the work will be released, and she expected a single answer.

The MCP project uses two licenses, split by the kind of contribution. Code and specifications are licensed under Apache-2.0. Other documentation is licensed under CC-BY-4.0.

So the first colleague's code fix and specification correction both fall under Apache-2.0, because the specification is grouped with code even though it is written text. The second colleague's guide paragraph is documentation other than the specification, so Ingrid records CC-BY-4.0 for it.